The file at `review-cases/<id>.json` (the Amazon S3 path) should be treated as read-only by your team. It's the Safety Case, Anthropic's investigation request in Enterprise Frontier Safeguards (beta), and Anthropic updates it in place, for instance on closing. Don't edit or move it, and don't delete it while `status.type` is `open`. Should Anthropic find no valid file, it writes no closed version. Because of these overwrites, an Amazon EventBridge rule can match one file several times, so check `status` inside it.